**The documented example for `anthropic_beta_agent`**

The `anthropic_beta_agent` reference page of the Anthropic Terraform provider includes an example agent. Its `model` block picks `claude-opus-5-5` with high effort and standard speed, its `tools` list holds a single `agent_toolset_20260401` entry, and its `multiagent` block uses `multiagent_20261001` with workflows enabled. The three arguments look like this:

```terraform
model = {
  id     = "claude-opus-5-5"
  effort = { high = {} }
  speed  = "standard"
}
tools      = [{ agent_toolset_20260401 = {} }]
multiagent = { multiagent_20261001 = { workflows = { enabled = {} } } }
```